`client.beta.sessions.events.stream` opens a session's event stream in the Python SDK for Claude Managed Agents (beta). To follow a workflow run, the execution of an agent-written program that runs many agents, open the stream first, send the `user.message` inside the `with` block, and then match on each `event.type`.

```python
with client.beta.sessions.events.stream(session_id) as stream:
    client.beta.sessions.events.send(
        session_id,
        events=[
            {
                "type": "user.message",
                "content": [
                    {
                        "type": "text",
                        "text": "Which contracts in /contracts have a change-of-control clause?",
                    },
                ],
            },
        ],
    )
    for event in stream:
        match event.type:
            case "workflow_run.created":
                print(f"Run started: {event.name}")
```